**Does a Claude Code plugin cost me anything if I never actually use it?**

*I installed a few plugins months ago and left them on. I assumed they sit idle until I call them, so they're free, right?*

That assumption is wrong. An enabled Claude Code plugin can add tokens to every session, including sessions in which you never touch it, and those tokens count against your usage. The standing cost comes from the names and descriptions of the plugin's skills, agents and commands, which are added to the session whether or not anything runs. To see the figure for one plugin, run `claude plugin details` with the plugin's name in your shell and read the always-on line. If you only use the plugin and don't maintain it, your ways to remove that cost are to disable or uninstall it.